Five years of used questions sit in one text file at a pub-quiz company, and the file is well past a quarter of a megabyte. The developer wants the question-writing agent on Claude Managed Agents to consult it in every session so that nothing repeats.

A memory store (public beta) can hold the material, though not as one piece. The unit inside a store is a memory: one text file with a `mem_...` ID, scoped to its store and addressed by its `path`. Each memory is capped at 100KB, and many small files are the preferred layout. Splitting by topic works well, with one Python call per file against an existing `store`:

```python
client.beta.memory_stores.memories.create(
    store.id,
    path="/used_geography_questions.md",
    content="Longest river in Asia. Capital of Mongolia...",
)
```

History, sport and music get their own paths, and any topic approaching 100KB is divided again.